An administrator who connects Claude Desktop on 3P to the Foundry provider can have users sign in to Entra ID in one of three ways: with a device code, through the system browser, or through the OS identity broker. Device code is used if nothing is chosen. The choice is written as `device-code`, `browser` or `broker` in the enum key `inferenceFoundryAuthFlow`, which was introduced in version 1.19367.0 under the label "Entra ID sign-in flow".